Several plugins can live side by side in Claude Code, each bringing skills of its own in its installable bundle. To make that coexistence work, a skill that comes from a plugin has a command with the plugin's name, a colon, and the skill's name, as in `/my-plugin:review`. That prefixed form is the namespacing Claude Code applies to plugin skills.